An intern inherits a long Claude Code slash command that checks a repository, compares two branches and gives advice, all in one unbroken run of text. He needs to see where each stage begins and ends.

The "commented sections" pattern, from the command-development skill of the plugin-dev plugin (GitHub repository anthropics/claude-plugins-official), divides a complex multi-step command into parts labeled with HTML comments. In its example, each numbered label is followed by a comment describing what that part does:

```markdown
<!-- SECTION 1: VALIDATION -->
<!-- This section checks prerequisites before proceeding -->

Checking prerequisites...
- Git repository: !`git rev-parse --git-dir 2>/dev/null`

<!-- SECTION 2: ANALYSIS -->
<!-- Analyzes the differences between branches -->

Analyzing differences between $1 and $2...

<!-- SECTION 3: RECOMMENDATIONS -->
<!-- Provides actionable recommendations -->
```

The exclamation mark followed by a backticked command is the Bash execution syntax, used here to check for a Git repository. `$1` and `$2` are positional arguments. The intern can apply the same three labels to his file.